How often should an on-disk identity token be replaced? For Workload Identity Federation with JWTs carrying a `jti` claim (single-use by default), replace it well within the lifetime of the Anthropic access token it was exchanged for, so a new JWT is waiting before the Anthropic SDK's next refresh. A refresh that finds an unrotated token fails with `jti_reused`. A process restart fails likewise if it presents an already exchanged JWT for Claude API access. The file to keep fresh is the one set in `ANTHROPIC_IDENTITY_TOKEN_FILE`.